**Q: I lack permission to manage federation rules, so it's the manual route for my MCP tunnel. What do I have to gather?**

Manual authentication for an MCP tunnel stack on Claude Platform (research preview) runs on two static credentials that you supply. The first is the tunnel token, which you get from the Claude Console. The second is a server certificate, and it must be signed by a CA that you register in the Console. Anthropic connects to the tunnel only after a CA certificate is registered. Handle the token and your TLS private keys as high-value secrets: an attacker holding the token and one of those keys could impersonate your proxy and read MCP request payloads.